When a user asks for AI Companion features to be toggled in a Zoom meeting, the app that receives the request can see who asked and in which direction before it answers. The Zoom Meeting SDK for Windows supplies the requester's ID as an `unsigned int` through `GetRequestUserID()` and the direction as a bool through `IsTurnOn()`. Approval is `Agree(deleteAssets)` and refusal is `Decline()`. The Zoom plugin in Anthropic's knowledge-work-plugins repository shows these as methods of `IAICompanionFeatureSwitchHandler`, delivered by `onAICompanionFeatureSwitchRequested`:

```cpp
void onAICompanionFeatureSwitchRequested(
    IAICompanionFeatureSwitchHandler* handler) override
```